**Q: I run IT for an office full of desk phones, and I'd love a script that adds new handsets and restarts the stubborn ones. What Zoom permission does that fall under?**

Device management belongs to the classic OAuth scope `phone:write:admin`, a named permission described as "View and manage all users' phone information". The Zoom plugin's classic scopes reference in `anthropics/knowledge-work-plugins` associates it with "Add a device", "Update a device" and "Delete a device", and with "Reboot a desk phone" for restarts. The list also has "Assign an entity to a device" and "Unassign an entity from the device", the APIs to add, update and delete a provision template, and "Delete firmware update rule".